# Decision guide: should an installed artifact app get full access?

Claude Desktop can install an artifact as a desktop app (beta). The highest permission such an app can request is "Full access to this computer." These questions help with the answer.

**What would you be granting?** The app could run any program and read, change, or delete your files without asking each time. Full access also covers the other four permissions (notifications, keyboard shortcuts, floating over other windows, and a menu bar item or system tray icon) unless you or your organization turned them off.

**Do you trust everyone who wrote it?** Allow full access only if the answer is yes. Anthropic doesn't review apps before you install them. Claude generally doesn't let an app request full access when someone outside your organization wrote part of it or when Claude can't confirm who made it. On Free, Pro, Max, and Ultra plans, every user other than you counts as outside your organization.

**Does it load code from another site?** An "Allow" applies to one version, so Claude asks again after any update, your own edits included. Code loaded from another site is the exception: it can change with no new request. A "Don't allow" stays in place until you change it.

**What can you reverse later?** Select "Permissions" from the app's name in the macOS menu bar while it's open, from the title bar menu on Windows (right-click or Alt+Space), or from File > Apps in Claude Desktop while the app is open. Turning off full access stops the programs the app started, except any that separated themselves from it. It doesn't undo changes already made. It can also reload or close the app, so save your work first. "Report Artifact," if available, is in the same menu as "Permissions."